Walt notices that his hardware store is out of something only when a shopper asks for it. He wants a habit that catches shortages earlier.

With Google Calendar connected, the inventory-planner skill in Anthropic's Small Business plugin tells Claude to offer a recurring block for the restock review, weekly or biweekly depending on lead times. The skill holds that this works far better as a rhythm than as an emergency. In its words, an owner who looks at the buy list (the items to restock) "every Tuesday for twenty minutes rarely stocks out," while one who looks when a customer asks for something already has the problem.

The offer is made once. If Walt declines the calendar block, Claude is told not to ask again.